**Surely the Google managed option for Claude on Google Cloud trails the Anthropic managed one on refusal support?**

It doesn't. Claude Models on Google Cloud has identical coverage for classifier refusals (responses in which a safety classifier declined the request and `stop_reason` is `refusal`) under both options. Each offers them in the Messages API with the status Available, for twelve models:

| Family | Versions |
| --- | --- |
| Claude Fable | 5.2, 5.1, 5 |
| Claude Mythos | 5.2, 5.1, 5 |
| Claude Opus | 5.6, 5.5, 5 |
| Claude Sonnet | 5.6, 5.5 |
| Claude Haiku | 5.5 |

Microsoft Foundry (hosted on Anthropic) has exactly this list as well, so one table describes all three.